**Our Go modules import from `go.example.com`, but the code lives on `git.example.com`. Which one goes in the allowlist, and is that all?**

Both go in, and there's a second step. For a Claude Managed Agents (beta) cloud environment with `limited` networking, add the module's host and any other host storing its code to `allowed_hosts` (Python):

```python
environment = client.beta.environments.create(
    name="go-internal",
    config={
        "type": "cloud",
        "networking": {
            "type": "limited",
            "allowed_hosts": ["go.example.com", "git.example.com"],
            "allow_package_managers": True,
        },
    },
)
```

Then, in every session, have the agent run `go env -w GOPRIVATE=go.example.com` before it fetches the module; separate multiple hosts with commas. `GOPRIVATE` stops Go from verifying the module against `sum.golang.org`, so reserve it for hosts you trust.